"The AI-native engineer: How Netflix moves engineers up the Claude Code maturity ladder" is a Code with Claude session about Netflix's use of Claude Code. According to the session's description, Netflix scales Claude Code across 3,000+ developers and uses a maturity model to do so. That model separates two states: "uses AI" and "productively changes how software gets built."